Aisha, a backend developer at a software consultancy, keeps her team's status report rules in a local folder. She wants a Python script to send that folder to Anthropic one time and hand back something she can point to later.

That is a Skill upload on the Claude Platform. A Skill is a folder of instructions, scripts and resources, and it contains a `SKILL.md` file. With the Anthropic Python SDK, the `files_from_dir` helper supplies the folder to `client.skills.create`:

```python
import anthropic
from anthropic.lib import files_from_dir

client = anthropic.Anthropic()

skill = client.skills.create(
    display_name="Status Report Generator",
    files=files_from_dir("status-report-skill"),  # folder containing SKILL.md
)

print(skill.id)
```

The returned `skill.id` is the value Aisha references in future `messages.create` requests. Those requests need the code execution tool enabled in order to use the Skill.